An agent with prompt caching that sheds old tool results in many tiny steps pays cache write costs at each step. The new prefix can be reused by later requests, yet each removal still has to be large enough to be worth invalidating the cache. A minimum size per clearing solves this. On the Claude API, that minimum is `clear_at_least`, a parameter of the tool result clearing strategy `clear_tool_uses_20250919` in context editing (beta, header `context-management-2025-06-27`). For example, `"clear_at_least": {"type": "input_tokens", "value": 5000}` sets it to 5,000 tokens.